**Where does `Anthropic::Client.new` get credentials when I pass it nothing?**

*Reviewing a pull request. The author removed the `api_key:` argument from our Claude API client and it still authenticates. Magic?*

No magic, and the change is a good one. Called without arguments, the Anthropic Ruby SDK client resolves credentials from the environment: `ANTHROPIC_API_KEY`, or `ANTHROPIC_AUTH_TOKEN`, or a profile created by signing in with the `ant` CLI command `ant auth login`. The author's machine has one of those.

```ruby
require "anthropic"

client = Anthropic::Client.new
```

Prefer this form for local development, and don't hardcode a key. The explicit argument is meant only for cases where you must inject one specific key:

```ruby
client = Anthropic::Client.new(api_key: "your-api-key")
```